The `--autocompact` flag sets Claude Code's auto-compact window, the point at which a conversation is compacted, for a single launch.

```bash
claude --autocompact 500k
```

A size given this way overrides whatever window is defined in any settings scope, managed settings included. The flag does not write anything back, so the saved setting stays as it was. A usable `CLAUDE_CODE_AUTO_COMPACT_WINDOW` environment variable still outranks the flag.